`.review-schema.yaml` is the file where the tabular-review skill of Anthropic's corporate-legal plugin (claude-for-legal repository) writes its column schema, next to the review output. The skill describes it as the reusable artifact: the user can edit it, add a column, or re-run it against new documents. Claude is told to show the schema to the user and get confirmation before fanning out, the step in which one sub-agent per document runs in parallel.